If the default workspace is missing when you look up workspace IDs programmatically on Claude Platform, the request lacked a parameter. The Claude Console has no such gap: at `platform.claude.com/settings/workspaces`, the default workspace appears with the others, and the **ID** column gives each identifier. To get it from the Admin API as well, call List Workspaces with `include_default=true`.